`vouch-promote` belongs to Vouch, a plugin in the Claude plugin marketplace. The listing describes its job as "Tournament-gate ANY change to a Claude Code artifact." The candidates that it accepts can be prompts, SKILL.md files, subagent definitions, MCP/settings configs, hooks, agent flows or full `pipeline.md` files, the last being the files that describe a vouch pipeline's stages.